Two hundred lapsed names sit in a landscaper's export, sorted by who has been silent longest. The top rows are one-off leaf cleanups from years ago, and he has one free afternoon to make calls.

The review-reputation skill in Anthropic's Small Business plugin tells Claude to sort the list of quiet customers, those well past their own normal ordering interval, by past value and not by length of silence. Its reasoning is that an owner has time for fifteen conversations, not two hundred, and those fifteen should be the relationships that mattered.

The skill ranks value measures in order of usefulness: lifetime spend, then order frequency, then most recent order size. Claude is to use whichever one the connected data actually supports and say which it used. If the landscaper's export has job dates but no amounts, the ranking rests on frequency, and the report states that.